**Honestly, how bad is it if the push of `claude-lock.json` fails at the end of our CI job? The `ant apply` step itself succeeded.**

It breaks the next run. `ant apply` manages only the Claude API resources listed in `claude-lock.json`, so when a run's lockfile never reaches your default branch, the following run has no record of what was just created. One of two things happens:

- The next run creates the new resources again, and scheduled deployments are duplicated along with the rest.
- If the first run also updated an existing resource, the next run refuses to apply instead.

On GitHub, rules that block direct pushes to the default branch cause this situation. Make sure the job can push the lockfile commit, and treat a failed push as something to fix before the next apply.